**Searching AWS for a group check that does not exist**

An AWS engineer spends an afternoon trying to make a role's trust policy admit only the "Research" group, so that other staff cannot run up Claude costs through the Office add-in's role.

AWS has no condition key for group membership with an OIDC identity provider. On the Bedrock direct path of Claude for M365, access to the role is narrowed in Microsoft Entra ID instead. An administrator opens the enterprise application whose ID the trust policy names, assigns the users and sets "Assignment required?" to Yes. Entra ID then issues tokens for that application only to assigned users.

Her fallback idea, one role per team, meets a limit. Assignment controls who can get a token, not which roles that user can assume. Every assigned user passes the trust policy of each role that names the application.